**Q: Why does Claude in Outlook say "Can't check this email's label" on mail I receive? A coworker got "Claude is unavailable for this email" too.**

Both messages appear when your organization blocks sensitivity labels in Claude for Outlook. They mean that the email has a blocked label or that Claude could not check its label.

One cause is missing consent. Claude for Outlook reads mail and calendar data through Microsoft Graph, which needs a one-time grant from an administrator. Where sensitivity labels are blocked, people see "Can't check this email's label" on received email until that consent is granted.

If the screen also says "This Outlook client doesn't support Microsoft Graph sign-in", your client cannot run the label check. Update Outlook or use Outlook on the web.